**Check the models and set the retention mode** is the Amazon Bedrock step where setup continues for an AWS account on which AWS has already turned on zero data retention (ZDR). Such an account needs no opt-in. Before that step, check which end customers (your company's customers) are eligible, and move all other Claude traffic to an account without ZDR. Any account that lacks ZDR starts earlier, at **Request access in AWS**, even if it is already linked in the Verification Portal. Your Anthropic account team can say which accounts have ZDR.